`path_prefixes` is the field on a Claude Tag Bundle credential that shows whether the credential is confined to certain paths. Such a credential lets Claude call an outside service from Slack, and it covers all paths unless path prefixes are sent. Create one without them, and the response from the Claude Tag API (beta, Claude Enterprise organizations only) shows the list empty:

```json
"path_prefixes": []
```

An empty list therefore means that the credential applies to every path. As for HTTP methods, Claude can use the credential with all of them.